**Q: I figured `docker compose up -d` takes care of certificate renewal for our Claude Enterprise MCP tunnel. We brought our own CA. Anything left to do?**

Yes. On Docker Compose you schedule renewal yourself, and using your own CA doesn't exempt you. Run this command daily, for example with cron, as a user with access to Docker:

```bash
cd /path/to/mcp-tunnel && docker compose run --rm -T setup renew-cert --output=dir:/data --renew-before=720h
```

Replace the path with your deployment directory, and set up an alert for when the command fails. The only certificate option that skips this scheduling is **Your own server certificate**, where you issue the proxy's certificate and renew it before it expires. Both the **Setup token** and **Your own CA** options need the daily job.